**Q: Where does the Common Room prospect skill keep more detail on filters and how to build lists?**

The skill names one reference file, `references/prospect-guide.md`. It covers four topics: filter types, signal-based sorting, object type distinctions and list-building strategies. The two object types that the prospect skill itself distinguishes are `ProspectorCompany`, for companies not yet in Common Room, and `Organization`, for companies already in the workspace. The prospect skill belongs to the partner-built Common Room plugin in Anthropic's knowledge-work-plugins GitHub repository, at `partner-built/common-room/skills/prospect/SKILL.md`.